**When Claude Approvals evaluates a pull request**

Claude Approvals evaluates a GitHub pull request after events such as a push or an approval. Each evaluation can change the title of the **Claude Approvals** check, which is the text beside the check's name that gives the approval status. A push deserves particular attention: when it changes the diff, approvals given earlier can stop counting. Read the title again after someone approves or after you push.